**Q: One of our services requests conversation summaries itself, and another lets compaction fire at a token threshold. Both use Claude Opus 5.6. Can I make the same `max_tokens` change in both?**

The values match, but they belong on different requests. Compaction (in beta) needs `max_tokens` of at least 16,000, or at least 64,000 with streaming at `xhigh` or `max` effort.

- **On-demand service:** raise the limit on the request that asks for the summary. Your code should also handle the case where the summary is missing.
- **Threshold service:** raise the limit on every request that turns compaction on.

Check the threshold service carefully. A limit that is too low there can leave the summary cut off or absent, and no error is returned to tell you.